"Automatically approve" is a setting in Claude in Chrome, Anthropic's browser extension, under which Claude works through a task without stopping for permission at every step. Oversight comes from a separate check that runs before anything consequential, like submitting a form, sending a message, or downloading a file. The check reviews the action against what the user originally asked for and blocks anything that doesn't match.